**Worked example: discounting one year of cash flow in the dcf-model skill**

The dcf-model skill, titled DCF Model Builder, belongs to the model-builder agent plugin in Anthropic's anthropics/financial-services GitHub repository. It instructs Claude to build discounted cash flow (DCF) valuations, and it discounts under the mid-year convention. Cash is assumed to arrive in the middle of each year, so the discount periods run 0.5, 1.5, 2.5, 3.5, 4.5 and onward. With WACC as the weighted average cost of capital, the factor for any year is:

```
Discount Factor = 1 / (1 + WACC)^Period
```

Each year's present value (PV) is its unlevered free cash flow (FCF) multiplied by that factor. The skill's own illustration covers Year 1:

```
FCF = $1,000
WACC = 10%
Period = 0.5
Discount Factor = 1 / (1.10)^0.5 = 0.9535
PV = $1,000 × 0.9535 = $954
```

How many years get this treatment depends on the company. Five years is the skill's standard for most analyses. High-growth companies with a longer runway call for 7-10 years, while 3 years suits mature, stable businesses.

Terminal value, the value of cash flows beyond the forecast, is discounted in the same way: PV of Terminal Value = Terminal Value / (1 + WACC)^Final Period. The final period accounts for timing, and in a 5-year model using the mid-year convention the skill sets it at 4.5, the same period that applies to the fifth projected year.